When reviewing someone else's evaluation of a Claude application, the decision about any change stays with the person who owns that evaluation. The reviewer supports the decision by saying what they saw, explaining why it could matter, and proposing a single concrete change. A flat verdict such as "this is wrong" is avoided in favour of softer openings, for example "one thing that can cause trouble here is...". An item written in this three-part, suggestion-style form is what a useful eval audit finding looks like.